**Our staging and production apps use separate workspaces. Can I pass a staging response ID in production to compare the prompts with cache diagnostics?**

No. Claude's cache diagnostics compares a Messages API request with the earlier one named by `diagnostics.previous_message_id`, and that earlier request must have run in the same organization and the same workspace as the current one. The fingerprints used for the comparison are scoped that way.

With an ID from another workspace, `cache_miss_reason.type` comes back as `previous_message_not_found`. No comparison was produced, so the result says nothing about whether the prompts differ. To compare the two prompts, send both requests from one workspace, close together in time, with the `diagnostics` object included on each.